**A deleted route that is still there**

A ticketing startup retires an old events server and removes its route from the configuration of its Claude Enterprise MCP tunnel. After the Helm upgrade, the route is still in place. The deployment script turns out to include `--reuse-values`, which someone added to keep the command short.

That flag is a known cause: with `--reuse-values`, Helm can keep a route that was deleted. The fix is to drop the flag, make edits in `values.yaml`, and pass the complete file on the upgrade, along with the recorded chart version and digest:

```bash
helm upgrade mcp-tunnel \
  oci://us-docker.pkg.dev/anthropic-public-registry/charts/tunnel:<chart-version>@<chart-digest> \
  -n mcp-tunnel \
  -f values.yaml
```

The file should contain the whole configuration, with the retired route removed. The command uses the default name `mcp-tunnel`, which an install with another install name replaces with its own.